`allow_package_managers` is an optional boolean in the `limited` network policy of a Claude API cloud environment (beta, `POST /v1/environments`). When `true`, it permits outbound access to public package registries such as PyPI and npm, beyond the domains in the `allowed_hosts` array. A newly created environment gets `false` by default. The flag must be `true` whenever the config specifies `packages` to install.

```json
"config": {
  "type": "cloud",
  "networking": {"type": "limited", "allow_package_managers": true},
  "packages": {"pip": ["numpy"]}
}
```